A robotics startup tracks its dependencies in a dashboard that counts down the days until each one expires. The row for `claude-mythos-preview`, which powers a log-analysis prototype on the Claude API, has no end date, so the dashboard paints it as safe.

The blank is misleading. `claude-mythos-preview` was deprecated on June 9, 2026, and its retirement date is listed as "To be announced". Deprecated means the model is still functional but no longer recommended, and Anthropic warns that deprecated models are likely to be less reliable than active ones.

The developer changes the row to "Deprecated, date pending", watches platform.claude.com/docs/en/about-claude/model-deprecations for the announcement, and begins testing the prototype on an Active model. This status applies to Anthropic-operated platforms; partner-operated ones set their own schedules.